A TypeScript project that traces the Anthropic SDK has to choose between `@opentelemetry/sdk-trace-node` and a current `@opentelemetry/exporter-trace-otlp-http`. Exporter releases from 0.300.0 depend on an `@opentelemetry/api` newer than the node package permits. Choosing the current exporter means swapping the node package for four others and registering the tracer provider (the object that creates spans) per the Anthropic SDK tracing setup:

```bash
npm install @opentelemetry/api @opentelemetry/sdk-trace @opentelemetry/context-async-hooks @opentelemetry/core
```

Choosing the node package means pinning the exporter:

```bash
npm install @opentelemetry/exporter-trace-otlp-http@"<0.300"
```

With neither change, the exporter import fails with "Named export 'SeverityNumber' not found".